**Q: I'm assuming the Logo Generator plugin for Claude just sends my brand name off to an AI image generator. Is that how it works?**

No, at least not according to its Claude marketplace listing. The listing says of Logo Generator: "Brand marks drawn without a generative media model." The plugin's description instead speaks of drawing. It takes your brand name and palette, draws a vector symbol and a wordmark from them, and saves the result in your MegaScenes library. So by the listing's own claim, the mark that Logo Generator produces does not come out of a generative media model.